**Value and role of `ANTHROPIC_IDENTITY_TOKEN_FILE`**

`ANTHROPIC_IDENTITY_TOKEN_FILE` holds a file path, not a token. In a Kubernetes pod that uses Workload Identity Federation (WIF) for the Claude API, it points to where the projected service account token is mounted. With `mountPath: /var/run/secrets/anthropic.com` and `path: token`, the entry is:

```yaml
env:
  - name: ANTHROPIC_IDENTITY_TOKEN_FILE
    value: /var/run/secrets/anthropic.com/token
```

Each time the Anthropic SDK exchanges the Kubernetes token for an Anthropic access token, it reads that file from disk again.